# Pairing notes: two credentials, opposite cleanup rules

These notes come from a session between two engineers who maintain self-hosted Claude Managed Agents. Their billing agent now reaches its MCP server through a workload authorization grant (beta), where a `wag` vault credential has the server obtain an OAuth token for the agent. An older vault credential for the same MCP server was still around.

**The older credential goes away.** The first suggestion was to archive it. Archiving can leave a secret stored, so the plan changed: wait until nothing uses the secret, revoke it where it was issued, and delete the credential.

**The `wag` credential stays, even during a shutdown.** The newer engineer assumed that deleting it would be the quickest off switch. Deleting or archiving the credential or its vault makes running sessions call the MCP server with another credential or none, so both remain in place. Access is stopped by removing the MCP server's entries and toolsets from the agent and from each subagent that any of its versions lists, then having the authorization server refuse them and revoke their tokens.

**A restart is part of the job.** Someone could restore the MCP entry later. Until all servers have restarted, a token that they hold works again in that case. The shutdown isn't finished while any server is still waiting for its restart.

**The last step looks at other credentials.** Any other vault credential for that MCP server gets revoked at its issuer. Had the older credential still existed, it would have been handled here.

**One limit to record.** These steps stop the agent. Its author can continue to use other agents that the authorization server allows.